# Comparing the two branches of `paused_reason` on `anthropic_beta_deployment`

Anthropic's Terraform provider, which is public beta software, represents a Claude Managed Agents deployment with the `anthropic_beta_deployment` resource. A deployment binds an agent to what it needs to run autonomously: an environment, credentials, initial events and an optional schedule. The resource's `paused_reason` attribute has two read-only branches, and they differ in depth.

| Branch | Access | What the reference page lists beneath it |
|---|---|---|
| `paused_reason.error` | Read-only | A nested `error` attribute that holds the failed run's error |
| `paused_reason.manual` | Read-only | No nested fields |

The `manual` branch is the alternative to the `error` branch, and its documented schema ends at that name. The `error` branch continues into `paused_reason.error.error`, a read-only attribute that is divided into named error variants. Six of those variants follow, and the full set is longer:

- `session_resource_not_found_error`
- `skill_not_found_error`
- `unknown_error`
- `vault_archived_error`
- `vault_not_found_error`
- `workspace_archived_error`

Like `manual`, none of these six has any nested fields on the reference page. A full path such as `paused_reason.error.error.vault_not_found_error` is therefore the deepest level documented for that variant.

A deployment that already exists can be brought into this resource as well. The provider supports the `terraform import` command, which identifies the deployment by its ID:

```shell
terraform import anthropic_beta_deployment.example_beta_deployment '<deployment_id>'
```

In that command, `anthropic_beta_deployment` is the resource type, `example_beta_deployment` is only a sample resource name, and `<deployment_id>` stands for the ID of the deployment being imported.